Progress updates report on a slow tool call without ending it. In async tools on the Claude Messages API, a stable feature for select models like Claude Fable 5.1, an update is a late result that is also a running result. "Late" means any result sent after the first one for the same call, and "running" means the `tool_result` block has `status: "running"`. Because of that status, the call is still open after the update arrives.